Dana, a freelance translator, has noticed that Claude on her iPhone lacks the latest features. She has already opened the App Store, tapped her photo at the top of the screen, and scrolled down to a list of apps waiting for newer versions. Claude is among them. Her usual fix for an outdated app is to delete it and download it again, and she is about to do that.

The list in front of her holds the App Store's pending updates, and it offers the direct route. Tapping "Update" next to Claude for iOS updates the app to the newest version, so that tap is her remaining step. Users of Claude for Intune, the managed version of Claude for iOS for Enterprise plans, are an exception: their IT team controls when it updates if the organization installed it through Intune.